Searching for a tool entry to add to `tools`, a developer on a pharmacy-supply catalog comes up empty. The goal is a hosted agent that fans out across many supplier sheets in phases, and a colleague mentioned doing something similar in Claude Code.

Two features share a name. Claude Code has its own dynamic workflows, its `Workflow` tool. Dynamic workflows in Claude Managed Agents (beta) are separate, and they are turned on through the top-level `multiagent` field on the agent, not through `tools`. With the Python SDK:

```python
agent = client.beta.agents.create(
    name="Catalog lead",
    model="claude-opus-5-6",
    system="You maintain the catalog. For many supplier sheets, start a workflow run.",
    multiagent={"type": "multiagent_20261001", "workflows": {"type": "enabled"}},
)
```

The agent can then write a program that runs many agents, which the server executes in the background. Its sessions need a budget. The `multiagent_20261001` type is not accepted on Amazon Bedrock.